Pinning a Skill to one specific version takes a single optional field, `version`. The fields beside it, `type` and `skill_id`, cannot be left out. Together they form one entry, shown here in Python for Anthropic's `pdf` Skill with the optional field omitted:

```python
container={"skills": [{"type": "anthropic", "skill_id": "pdf"}]}
```

Entries like this one go into a list called `skills`, and that list sits inside the `container` parameter, which is how the Claude Messages API receives Agent Skills (folders of instructions, scripts, and resources that run through the code execution tool).